A team whose Claude API answers are good but stream out too slowly has a speed problem, and one option on Claude Platform addresses exactly that. It raises output tokens per second by up to 2.5x with no quality cost, and it doubles the standard token prices. That option is fast mode. Because it adds to the bill and saves nothing, it is the last lever to try, after everything from prompt caching through the advisor and orchestrator strategies.